**Auction listings due before bidding opens**

An auction house's Claude API agent researches each lot's background, and staff need results before a sale begins. The agent explores at a leisurely pace, so the developer considers rewriting its instructions on each loop to include the minutes used.

The technique that fits is telling the model that time matters and showing it the elapsed time, but placement matters. The clock goes in a new message appended after the newest user message, as a mid-conversation system message where the model accepts one. It should never be added by rewriting `system`.

In Anthropic's published runs, tasks handled this way finished sooner and cost less per task, for a small loss in score. That loss makes it a tradeoff, so the developer should compare time, cost per completed task and accuracy on the eval before keeping it.